Listeners on a self-hosted Claude Managed Agents server number one by default and three at most. The default one accepts API requests and also serves the console webpage, unless you turn the console off. Its address is `127.0.0.1:8400`, reachable only from the same machine until you set `server.addr`. The other two open only when you turn them on: the Prometheus metrics endpoint, by default at `localhost:9464`, and the listener for the egress gateway, by default on port 8410 on every interface.